**Worked example: three ways to authorize inference on Claude Platform on AWS**

A team has a backend IAM role that calls Claude in the workspace `wrkspc_01AbCdEf23GhIj`, authenticating with AWS SigV4. It compares three policies.

**Option A: the managed policy.** `AnthropicInferenceAccess` is the narrowest AWS managed policy that can run inference, and it handles synchronous and batch requests. It allows `CreateInference`, `CountTokens`, `CreateBatchInference`, `CancelBatchInference`, `DeleteBatchInference`, `CallWithBearerToken`, `Get*`, and `List*`, on `Resource: "*"`.

**Option B: all actions, one workspace.** The per-customer isolation pattern allows `aws-external-anthropic:*` on the workspace ARN and pairs it with an `Allow` for `aws-external-anthropic:CallWithBearerToken` on `Resource: "*"` when API keys are used. It leaves out `AssumeConsole`, which does not bind to a workspace ARN and does not belong on a single-workspace role. The role could still attach an already-registered encryption key to its workspace using `UpdateWorkspace`, and, knowing a telemetry destination's ID, add or remove its own workspace there.

**Option C: five actions, one workspace.** The backend makes only synchronous calls, so the team picks the minimal policy:

```json
{
  "Version": "2012-10-17",
  "Statement": [
    {
      "Effect": "Allow",
      "Action": [
        "aws-external-anthropic:CreateInference",
        "aws-external-anthropic:CountTokens",
        "aws-external-anthropic:GetModel",
        "aws-external-anthropic:ListModels",
        "aws-external-anthropic:GetWorkspace"
      ],
      "Resource": "arn:aws:aws-external-anthropic:us-west-2:123456789012:workspace/wrkspc_01AbCdEf23GhIj"
    }
  ]
}
```

The team also records how to shut off model calls for another role that uses option A. Denying `CreateInference` alone would leave batch submission open, because `CreateBatchInference` is its own action. The deny has to name both actions.